FreeSans for body text and FreeSans Bold for headers is the font pairing of a dramatic, cosmic presentation theme in Anthropic's anthropics/skills repository. Headers and body text therefore share the FreeSans name, with bold specified for the headers. The theme that uses this pairing is Midnight Galaxy, which belongs to the theme-factory skill.